Three client projects share one pool of developers at a trade-show kiosk software shop. The owner currently splits the Claude Code bill into equal thirds, although one project clearly uses far more than the others.

Cost tracking and allocation is a common use of the Claude Code Analytics API: organizations monitor spending patterns and assign costs by team or project. Each daily record names an `actor` and lists a `model_breakdown` whose `estimated_cost.amount` is in US cents. Join actors to your own project mapping, as this Python does:

```python
for record in response["data"]:
    actor = record["actor"]
    who = actor.get("email_address") or actor.get("api_key_name")
    cents = sum(m["estimated_cost"]["amount"] for m in record["model_breakdown"])
    totals[project_of[who]] += cents
```

An `amount` of 113 means $1.13. These are estimates, and they cover only Claude Code usage on the Claude API.